**`data` and `next_page` in Get Plugin Usage**

The Get Plugin Usage endpoint of the Claude API (`GET /v1/organizations/analytics/plugins`) responds with two top-level fields. The first, `data`, is an array of `AnalyticsPluginActivity` objects, which are the rows of plugin usage metrics. The second, `next_page`, is a string or null. As a string, it is an opaque cursor that points to the following page of results and is sent back in the `page` query parameter. A null `next_page` means that no more results remain.